**bedrock-runtime: can I use adaptive thinking with Opus 5.6?**

*Using Amazon Bedrock (bedrock-runtime). Opus 5.6 supported? What else?*

Claude Opus 5.6 is supported. Adaptive thinking, which has Claude decide on each request whether and how long to reason, is available on Amazon Bedrock (bedrock-runtime) through the Messages API. The Opus models covered are Claude Opus 5.6, 5.5, 5, 4.8, 4.7, and 4.6. For Sonnet, you can use Claude Sonnet 5.6, 5.5, 5, and 4.6. Claude Fable 5.2, 5.1, and 5 are included, as are Claude Mythos 5.2 and 5.1, and Claude Haiku 5.5.

Watch one difference: Claude Mythos 5 is listed for adaptive thinking on Amazon Bedrock, but it isn't on the bedrock-runtime list.